The status value `"ended"` is how the Claude Message Batches API signals that a batch has finished processing. In C#, the comparison is made against `batch.ProcessingStatus`. To compare against the batch's present state rather than a copy obtained earlier, code using the Anthropic C# SDK first gets the batch again by passing `batch.ID` to `client.Messages.Batches.Retrieve`.

```csharp
var latest = await client.Messages.Batches.Retrieve(batch.ID);
bool stillRunning = latest.ProcessingStatus != "ended";
```